**Am I right that every letter from the Claude prior-auth skill has to be marked as an AI draft?**

Yes. The Decision & Notification subskill of the Prior Authorization Review Skill, in Anthropic's anthropics/healthcare repository, requires every notification letter to carry this disclaimer prominently at the top, before any other content:

```
⚠️ AI-ASSISTED DRAFT - REVIEW REQUIRED
Coverage policies reflect Medicare LCDs/NCDs only. If this review is for a
commercial or Medicare Advantage plan, payer-specific policies were not applied.
All decisions require human clinical review before finalization.
```

Beyond labeling the letter a draft, the text makes three points. The coverage policies used reflect only Medicare LCDs/NCDs. For a commercial or Medicare Advantage review, the payer's own policies were not applied. And no decision is final until it has had human clinical review.